# Worked example: checking a disabled telemetry destination on Google Cloud

An administrator uses Claude through Google Cloud (Anthropic managed) and has a telemetry destination that is currently disabled. She wants to know whether it accepts spans, and she wants it to remain disabled while she finds out.

The beta Test a Telemetry Destination endpoint of the Claude API fits this need for two reasons. It works on disabled destinations, and it alters nothing about them: the configuration, the `state` and the `delivery_health` are the same after the call as before it.

She stores the destination's ID, a string beginning with `tdst_`, in `DESTINATION_ID`, and her project in `ANTHROPIC_GOOGLE_CLOUD_PROJECT`. The bearer token comes from `gcloud auth application-default print-access-token`:

```bash
curl https://claude.googleapis.com/v1/projects/$ANTHROPIC_GOOGLE_CLOUD_PROJECT/locations/global/claudeOrganization/invoke/v1/organizations/telemetry_destinations/$DESTINATION_ID/test \
    -X POST \
    -H 'Content-Length: 0' \
    -H 'anthropic-version: 2026-10-21' \
    -H "Authorization: Bearer $(gcloud auth application-default print-access-token)"
```

The call returns HTTP 200, which she does not treat as the answer, because the endpoint gives 200 for failed deliveries as well. She looks at the body:

```json
{
  "result": {
    "type": "success"
  },
  "type": "telemetry_destination_test"
}
```

Here `result.type` is `success`, so the destination answered the `anthropic.test` span with a 2xx status. Had the value been `failure`, the span would not have been delivered, and she would have found the cause in the result's `error` field. In either case the destination is still disabled once the test is over.